**Five ledgers compared for the cash-flow-snapshot skill**

The cash-flow-snapshot skill, part of Anthropic's small-business plugin, favours no accounting ledger over another. The connected one supplies the forecast's ledger legs, meaning accounts receivable (AR) aging and accounts payable (AP), both with due dates, plus recurring fixed costs and the cash balance. Coverage differs by product.

| Ledger | What the skill draws from it |
|---|---|
| MYOB | AR and AP legs only. It is read-only, holds no bank or cash balances, and its reporting reaches back three financial years. |
| NetSuite | AR, AP, fixed costs and the cash balance, through reports and SuiteQL. |
| QuickBooks | AR aging, AP, recurring costs and the balance sheet. |
| Xero | Aged receivables, bills, bank account balances and the organisation record (currency, financial year). |
| Zoho Books | Cash, AR, AP and the organisation record, through the calls listed below. |

MYOB is the only ledger of the five that cannot give the opening balance. From it Claude is told to take AR aging, payables, sales totals and standard payment terms, and then to get the bank balance from the owner or from a processor. If nobody can supply one, the forecast is headed "no opening balance — net change only".

Zoho Books is read through several separate calls. Cash is the `current_balance` field from `list_bank_accounts`, added up over active accounts. Receivables come from `list_invoices` with `status=unpaid`, using the `due_date` on each invoice, and `response_option=1` returns the summed balance. Payables combine open entries from `list_purchase_orders` with `list_expenses` filtered to `status=unbilled`. The organisation record is fetched with `get_organization`.